**Q: How do I switch on full Owner-level admin rights for a custom role in Claude Enterprise?**

Use Owner access (beta), the permission that gives a custom role all of an Owner's admin permissions:

1. Go to Organization settings > Roles.
2. Open the role you want to edit, or click "Add role" to create one.
3. On the Permissions tab, turn on Owner access.
4. Click "Save role."

Owners, Primary Owners, and custom roles with Identity & Access set to "Can manage" can turn it on. It matches the Owner role rather than the Primary Owner role, and it reaches only users whose role is set to "Custom" and who belong to a group assigned to the role.